**Keeping developers out of auto mode**

Setting a managed starting mode in Claude Code leaves auto mode within reach: even with `permissions.defaultMode` in managed settings, a developer can still move a terminal session into auto mode, where a classifier model does the reviewing of actions. An administrator who wants the mode gone from those sessions needs a second entry in managed settings. That entry is `permissions.disableAutoMode`, and its value must be `"disable"`.